**When fuzzy matching cannot see a nickname**

For years a genealogy hobbyist has merged duplicate records with a script that compares spellings. It catches a mistyped surname every time. It has no way of knowing that a formal name and a nickname belong to the same person.

His script uses the traditional approach: string similarity, such as edit distance or Jaccard overlap on tokens, plus blocking rules. The Claude Cookbook guide "Knowledge graph construction with Claude" notes that this works for typos but fails on aliases like "Edwin Aldrin" and "Buzz Aldrin", which are two names for one person.

The guide replaces those heuristics with Claude-driven entity resolution. The extracted entities are grouped by type (PERSON, ORGANIZATION, LOCATION, EVENT, ARTIFACT), and Claude, using `claude-sonnet-5-5`, is asked to cluster the names of one type per call. Each cluster holds a canonical name and its aliases.